An MCP App tool that returns an image block and places its data in `structuredContent` leaves Claude without that data. Claude receives text for the image block, and the presence of any text from `content` means that the structured field isn't read. Only a result whose `content` yields no text whatsoever leads Claude to read `structuredContent` as JSON. For app tools, which a view registers so that Claude can change what's on screen, the dependable place for what Claude must know is a block with `type: "text"` inside `content`.